**Q: We're on a Claude Team plan, not Enterprise. Am I right that the faster SharePoint and OneDrive saving covers our plan too?**

Yes, Team is included. Anthropic's Claude changelog says faster file saving is generally available for eligible organizations on both Team and Enterprise plans. Note the word "eligible": availability is stated for eligible organizations on those two plans, so the plan type is one part of the condition. The feature itself concerns saves that Claude makes to SharePoint or OneDrive. For those saves, the Claude app can provide the file's contents in place of Claude writing them all out, and the save completes sooner as a result.